**Which npm package exports what for Claude tracing in TypeScript?**

*OpenTelemetry has so many packages that I keep importing from the wrong one. For a basic setup that prints Anthropic SDK spans to the console, where does each name come from?*

Four OpenTelemetry packages cover it, next to `@anthropic-ai/sdk` itself:

```typescript
import Anthropic from "@anthropic-ai/sdk";
import { context, propagation, trace } from "@opentelemetry/api";
import { AsyncLocalStorageContextManager } from "@opentelemetry/context-async-hooks";
import {
  CompositePropagator,
  W3CBaggagePropagator,
  W3CTraceContextPropagator,
} from "@opentelemetry/core";
import {
  ConsoleSpanExporter,
  SimpleSpanProcessor,
  TracerProvider,
} from "@opentelemetry/sdk-trace";
```

The `api` package gives you the `context`, `propagation` and `trace` objects used for global registration. The context manager lives in `context-async-hooks`, all three propagator classes come from `core`, and the provider, span processor and console exporter come from `sdk-trace`.